To learn what a Claude API cost report needs from them, readers turn to its last section: a request for measurement budget, an eval that must exist first, or "no changes recommended". Just before it come the skipped levers with reasons, preceded by the proposed changes, the ranked shortlist and the token profile. At the very top are scope, quality bar, baseline, platform and the pages fetched, with dates. This arrangement is the report skeleton that `/claude-api cost-optimize` follows.